**Q: New to Claude Code, using it with the Claude API. Does it collect usage stats out of the box, and can I turn that off?**

Yes to both. Usage metrics are on by default when Claude Code uses the Claude API. They cover latency, reliability and usage patterns, and they never include your code, prompts or file paths. To disable them, set one environment variable:

```bash
export DISABLE_TELEMETRY=1
```

Error reports and `/feedback` reports have their own variables (`DISABLE_ERROR_REPORTING` and `DISABLE_FEEDBACK_COMMAND`). Before you opt out, know that `DISABLE_TELEMETRY` also disables feature-flag evaluation, which can make Remote Control unavailable.